**If I allow a blocked skill, is it unblocked just for me?**

*I'm an Owner in our Claude Enterprise organization. I'd like to allow a blocked update so I can try it privately before the team sees it.*

Allowing doesn't work as a private trial. When you allow a skill or plugin version past Claude's security scan, the decision covers everyone in your organization who has access to that skill or plugin. Your case carries an extra consequence: because the version is an update waiting to replace an earlier one, members get the update once you allow it. Revoking the allow later won't bring the earlier version back. Read the files beforehand, and go ahead only if you trust where the version came from.